A finance team that wants Claude to look through its crypto accounting records, such as wallets, transactions or balances, can do so with the Breezing connector. Companies, contacts, rules, reports and tasks can be listed as well. The access comes from the Public API of the crypto accounting software Breezing, and the connector hands Claude the very API that the team relies on behind the product's dashboard.